Hobbyists on a beekeeping Q&A app watch Claude's answers appear as they are written. After seeing one answer halted halfway, the developer searches for some "retract" signal from the Claude Messages API that would wipe the words already displayed.

No such thing happens. In a streaming refusal, safety classifiers stop the response for a possible policy violation, sometimes after part of it has reached the app. Events already delivered stay exactly as they were, so the API cannot pull text back off the screen. Clearing it falls to the app.

The stop reason arrives only at the end, on the `message_delta` event. The handler should keep track of where it rendered the reply and check `stop_reason` once the stream finishes. If the value is `"refusal"`, it discards the partial answer and puts a message in its place, such as "This response was stopped. Try rephrasing your message."